Picking a table name, a column or an HTTP method is a choice from a set of available items, while "show descriptions" or "include header" is a feature that is either on or off. In an interactive HTML playground for data work, the first kind of decision is best given clickable cards or chips and the second kind a toggle, according to the data-explorer template in the Playground plugin for Claude Code.